intent.md is a file used in the AI-native SDLC playbook, the Claude Academy course on bringing Claude into the software development lifecycle (SDLC). The file is short and version-controlled, and it states three things: what is wanted, why it is wanted, and under which constraints. In one working session with Claude, intent.md becomes a requirements and design spec.